A second-grade co-teacher wants the lesson plan itself to warn her partner that some children cannot yet read the story aloud smoothly and need more than worksheets. Anthropic's `k12-lesson-differentiation` skill covers this for English language arts lessons in grades K–5. When the primary barrier appears to be decoding or fluency, Claude is told to add a flag to the teacher plan under BELOW TIER, the part about below-level students. The skill's example reads:

> "⚠ Foundational literacy note: If students cannot read this text aloud fluently, comprehension scaffolds will not close the gap — the prerequisite need is decoding/fluency intervention delivered separately. Read-aloud is an appropriate access bridge while that support is in place, not a substitute for it."

The flag exists because the skill treats decoding and fluency as hard prerequisites for comprehension.